**An outside contributor's pull request needs a maintainer's approval**

If you lack write access to a repository and open a pull request that changes a file covered by a rule in `.claude/approvals.yml`, expect to need another person's approval. That person has to hold write access, which makes them a maintainer, and can't be the opener. Pull requests from forks face the same condition. It comes from Claude Approvals: outside observe mode, where the check would end neutral, the **Claude Approvals** check can't pass on such a pull request until that approval arrives.